**We fetch the tool list fresh before each Claude API request so it always matches what's available. What could go wrong?**

Any difference in that list after the first request breaks preserved thinking. The API's prefix check verifies that what preceded a replayed `thinking` block is unchanged, and `tools` counts. Adding or removing a tool gives the pattern `tool_set_changed`, kind `tools_changed`; the `prefix_diff.py` script shows it as `tools: X added` or `removed`. Typical causes are a plugin or MCP server that connects late, a provider that disconnects, and a permission that changes.

The baseline fix is to declare the full tool set when the conversation starts, instead of refetching per request. For changes you can't foresee, the append-only routes are a `tool_addition` announcing a tool appended with `defer_loading: true`, and a `tool_removal` block.